The Safety Cases API, in beta as part of Anthropic's Compliance API, has value sets that can grow. Anthropic can add fields, new `policy_categories` values beyond ones like `cyber`, new `enforcement_action` types, and close reasons beyond `responded`, `window_ended`, and `ended_by_anthropic`. It can also add kinds of Safety Notice (a message from Anthropic) beyond `response_requested`, `warning`, and `question`. Client code should accept a field or value that it doesn't recognize.